Some horoscopes in a newsletter generator end mid-sentence, and the developer detects this by checking for a final period. He also estimates token counts from character length. The Claude Messages API response already reports both things.

```json
{
  "id": "msg_01XFDUDYJgAACzvnptvVoYEL",
  "type": "message",
  "role": "assistant",
  "content": [{"type": "text", "text": "Hello!"}],
  "model": "claude-opus-5-6",
  "stop_reason": "end_turn",
  "stop_sequence": null,
  "usage": {"input_tokens": 12, "output_tokens": 6}
}
```

In this Claude Opus 5.6 response, `stop_reason` is `end_turn`. It is `max_tokens` when the request's `max_tokens` limit ended the response, which is the signal for a cut-off horoscope. The `usage` object gives `input_tokens` and `output_tokens`, replacing the estimate.

The words are in `content`, an array of blocks, where a `text` block holds the text. The remaining fields are `id`, `type` (`"message"`), `role` (`"assistant"`), `model` and `stop_sequence`.